An operations researcher at a bike-sharing company inherits a warehouse table from a colleague who has moved teams. He has no business question yet. He simply doesn't know what the table holds, and he has been scrolling through sample rows trying to form a picture.

What he needs is table profiling, and the Data plugin for Claude Cowork has a skill for it. `/explore-data` profiles a table and summarizes what's in it. He adds the Data plugin and runs `/explore-data` on the unfamiliar table to get that summary.

The plugin's other named skill, `/write-query`, does a different job: it reads the warehouse model, writes SQL and answers a business question, so it suits him later, once someone asks something specific. Where an admin manages plugins, the Data plugin may not be available to him yet.